# How to review Claude for Government settings and add a skill after release 2026.12.04.1

These steps are for a Claude for Government administrator catching up on releases 2026.11.24.1 through 2026.12.04.1.

1. **Open Config > Product availability.** Look for the **Artifact types** group. Release 2026.11.24.1 created it to hold the Design and Slides settings together.

2. **Check the three Claude Desktop settings in the same area.** Release 2026.12.04.1 added **Keep awake**, **Sharing files open in other apps**, and **Screenshots of the screen and other apps**, each on by default. Turn off the first to stop the app from keeping computers awake, which needs Claude Desktop 2.7032.0 or later. Turn off the other two to stop Quick Entry, the Mac message box that opens over other apps, from offering other apps' files and screenshots, which needs 3.6556.1 or later.

3. **Read any warnings on the Config page.** Since release 2026.12.02.1, these values draw one, even if they were saved earlier:
   * a **Telemetry endpoint** ending in `/v1/logs`, `/v1/metrics`, or `/v1/traces`
   * an **Allowed workspace folders** entry such as `Projects`, which doesn't begin with `~`, `/`, a drive letter, or a folder variable such as `%OneDrive%`

   A flagged value still saves, so a successful save doesn't mean the value passed the check.

4. **Add a skill on the Plugins card.** Release 2026.11.24.1 made it possible to upload one skill from a `.skill` file or a zip of its folder.

5. **If the upload is refused, inspect the files.** A breaking change in 2026.12.02.1 made the card reject more kinds of invisible text, and any carriage return with no line feed after it (old Mac line endings). Skills added before that release were left as they were.